Suppose a Claude Enterprise administrator wants activity in either of two projects, limited to one user. Two project entries give the OR, and a user entry adds the AND, since values within a dimension are alternatives and different dimensions must all match. Only projects, RBAC groups and users can be matched (`project_id`, `rbac_group_id`, `user_id`); another dimension yields a 400, and the cap is 100 entries. On the beta Get Project Usage endpoint of the Claude API (`read:analytics` scope), these `dimension:value` pairs go in `filter[]`.

```
GET /v1/organizations/analytics/projects?filter[]=project_id:{id_a}&filter[]=project_id:{id_b}&filter[]=user_id:{id}
```